*From a curious analyst:* What kind of bad stuff does the Claude Enterprise Skill scanner actually catch? And if a Skill comes back clean, are we done?

**Answer:** Each scan of a custom Skill in claude.ai or Claude Cowork looks for signs of malicious behavior. Those signs include code execution that is hidden, transfer of your data to an outside service, and instructions that tamper with Claude's safeguards.

A clean result doesn't finish the job. Scanning adds to the manual review checklist and doesn't stand in for it, so a person still reads the files, tests scripts in a sandbox, and works through the remaining checks. If scanning is available to your organization, turn it on and do both. It doesn't cover Skills uploaded through the Claude API.